# Language comparison: where Anthropic SDK tracing differs

Teams that call Claude from several languages meet a few differences in the Anthropic SDK's OpenTelemetry support.

**Recording streamed responses.** In content mode, which adds prompts and responses to spans, a stream's span has the model response only if you read it with `messages.stream()`. These SDKs name it differently:

| SDK | Method |
| --- | --- |
| Go | `Messages.NewStreaming()` |
| Java | `messages().createStreaming()` |
| C# | `Messages.CreateStreaming()` |
| PHP | `messages->createStream()` |
| Rust | `create_stream(params).accumulate()` |

**Disabling propagation.** Every SDK except C# can stop sending trace context and baggage headers, which suits applications whose HTTP client instrumentation already sends them. Spans are still emitted. In Python:

```python
client = Anthropic(open_telemetry={"propagation": False})
```

**Tracing into MCP servers.** The SDK's tool span is current while it calls an MCP tool. The C# `ModelContextProtocol` package and the Python `mcp` package (2.0 and later) send trace context in `_meta`, so a server that reads it can attach spans under that tool span. The MCP SDKs for TypeScript, Go, Java, Ruby, and PHP don't send it by themselves.

**Getting `user.id` onto API spans.** This end-user attribute travels as baggage, the key-value pairs in the W3C `baggage` header. All SDKs except C# need the W3C baggage propagator registered, and TypeScript also needs a context manager. In any language, the ID must not contain an email address, and the API doesn't set it for organizations with a HIPAA or FERPA data-handling restriction with Anthropic.

**A Java version floor.** When the Java SDK sends no spans to the registered tracer provider, or no trace context to the API, another dependency has set `opentelemetry-api` below 1.57.0. Upgrading to 1.57.0 or later resolves it.